**Troubleshooting guide: unexpected results from the Claude Tag Slack workspace endpoints**

This guide covers the beta organization endpoints of the Claude API under `/v1/organizations/claude_tag/slack_workspaces`, which manage Slack workspaces for Claude Tag.

**A lookup returned an empty `data` field.** On List Slack Workspaces (`GET /v1/organizations/claude_tag/slack_workspaces`), the `slack_workspace_id` parameter finds a single workspace by its Slack identifier. An empty `data` means that the workspace is not set up. Once it is set up, `data` holds that workspace.

**The list endpoint returned 404 for a workspace.** Check whether the workspace is part of a Slack Enterprise Grid that the organization has connected. Such a workspace returns 404 until it is set up.

**A list request returned 503.** A request with `include_inherited=true` asks for each workspace's `settings` to hold what applies in that workspace. When a settings level could not be read, the request fails with 503 instead of resolving against that level.

**A `page` cursor did not resume the listing.** Compare the `include_inherited` value with the one on the request that the cursor continues. The cursor resumes only a request in which `include_inherited` is the same.

**An update stored nothing.** Update Slack Workspace (`POST /v1/organizations/claude_tag/slack_workspaces/{id}`) stores no setting from a request in which any value is refused.

**A setting kept its old value after an update.** The update is partial, and omitting a setting leaves it unchanged. To clear a stored setting so that the workspace inherits it, send the setting as null.